Before assigning tickets, a team lead wants a one-line picture of what a Windows bot must do between starting up and receiving a meeting's audio and video. The Zoom plugin's Windows Meeting SDK skill, in Anthropic's knowledge-work-plugins repository, lays out the core workflow of the Zoom Meeting SDK for Windows in four stages, in this order:

1. InitSDK, which initializes the SDK.
2. AuthSDK, which authenticates with a JWT.
3. JoinMeeting, which joins the meeting.
4. Raw data subscribe, which subscribes to raw data.

Two stages report back through callbacks. The authentication stage produces an OnAuthComplete callback, and the join stage produces an onInMeeting callback. The skill attaches a critical warning to this workflow: the app needs a Windows message loop, or these callbacks won't fire.